`type`, `configs`, `cache_control` and `allowed_callers` are the four parameters of the computer use toolset entry, the item in a Claude API request's `tools` array that gives Claude desktop control. `type` is the required one, and its value is `computer_toolset_20260801`. The remaining three may be left out. If `allowed_callers` is included, `["direct"]` is the single value it accepts. A common set of client toolset rules covers both this entry and the browser use toolset.

```json
{
  "type": "computer_toolset_20260801",
  "allowed_callers": ["direct"]
}
```